**RFC 7523: JWT Bearer Assertions in MCP**

RFC 7523 specifies JWT Bearer Assertions, the JWT assertion format used by the OAuth Client Credentials extension of the Model Context Protocol (MCP). With this format, a client signs a token using its private key and presents it as proof of identity, and the authorization server validates the signature with the client's registered public key. Of the two credential formats that the extension supports, JWT Bearer Assertions are the recommended one. The RFC is published at https://datatracker.ietf.org/doc/html/rfc7523.